**`--load-concurrency` and `--load-rate` with `--load-connections`**

`--load-concurrency` (calls in flight) and `--load-rate` (calls started per second) describe the whole MCP Inspector load run, not each connection, when `--load-connections` opens several HTTP or SSE sessions. The Inspector divides the workers among the connections as evenly as the numbers permit. It follows that the value of `--load-connections` may not be larger than the value of `--load-concurrency`.